**`/resume` and large Claude Code sessions**

The `/resume` command in Claude Code received two changes for large sessions in April 2026. Claude Code 2.1.116 (April 20, 2026) made it significantly faster, by up to 67% on 40MB+ sessions. Claude Code 2.1.117 (April 22, 2026) made it offer to summarize stale, large sessions before re-reading them, which matched the existing behavior of the `--resume` flag.